The calendar checkpoint in the social-content-engine skill, from Anthropic's small-business plugin, is the point where the owner approves the posting schedule before any design is made. The skill's gotchas file calls it "the cheapest place to catch misalignment." Its reasoning is that generating 10+ Canva designs takes API calls, time and user attention. All of that work is discarded if the calendar has the wrong dates or the wrong channels, or if the owner changes their mind about a theme.